Claude.ai is the first stop that Anthropic's article "Optimize code performance quickly" (October 6, 2025) recommends: paste short code snippets there before setting up complex profiling environments or writing benchmark suites. The aim is to determine quickly whether a performance issue is algorithmic, structural or configuration-related. Anthropic says that Claude, unlike traditional profilers that only show where time is spent, explains why code is slow and how to fix it. That analysis helps a developer decide between a quick code change and a comprehensive architectural review.